A build engineer named Tomás is preparing a Claude Code slash command that will be installed on Macs, Linux servers and Windows machines. Before it does anything else, the command has to find out which kind of machine it is running on.

The marketplace-considerations reference of the command-development skill (plugin-dev plugin, repository anthropics/claude-plugins-official) shows a cross-platform command that matches on the output of `uname`. Distributed commands must work across environments, so the example names the platform first. Its frontmatter, the YAML settings block at the top of the command file, includes `allowed-tools: Bash(*)`. The detection looks like this:

```
case "$(uname)" in
  Darwin*)  PLATFORM="macOS" ;;
  Linux*)   PLATFORM="Linux" ;;
  MINGW*|MSYS*|CYGWIN*) PLATFORM="Windows" ;;
  *)        PLATFORM="Unknown" ;;
esac
```

`Darwin*` means macOS, `Linux*` means Linux, and the three patterns `MINGW*`, `MSYS*` and `CYGWIN*` all map to Windows. Any other output falls to `*` and is labeled Unknown.